How a session that is already underway reaches a Claude Code project (Projects, in public beta) depends on your plan. Enterprise users carry the work over by hand, and Team users move a cloud session in with **Move to project**, because neither of those plans offers **Continue in project**. To see which choices a given session has, open its menu in the sidebar, check the **Move** submenu as well, and look for the entries named **Continue in project** or **Move to project**.